**How to get through a first session with Claude Cowork**

Claude Cowork is for handing complete tasks to Claude. A newcomer has three basics to cover, and the steps below take them in turn, after an optional step for people who prefer to see a walkthrough first.

1. **Watch the walkthrough (optional).** Claude Academy offers "Delegating your first task in Claude Cowork", a 4-minute video tutorial. Its topics match steps 2 through 4: setup, the first delegation, and the plan review.
2. **Set up folder access and connectors.** Think about which folder on your computer holds the material for the job and which of your tools it involves, and set those up.
3. **Delegate a first task.** To delegate is to hand the job off to Claude as a whole. An example is asking Claude to combine the meeting notes in a folder into one summary.
4. **Review Claude's plan.** In Claude Cowork you can read the plan for a delegated task before Claude makes changes on your machine. For the meeting notes, compare the plan with what you asked for, such as whether it deals with the notes you meant and leads to the summary you described.

The timing of step 4 is the detail to remember: the review comes after you hand off the task and before Claude alters anything on your computer.